The `dcf-model` skill, a discounted cash flow (DCF) model builder in Anthropic's financial-services repository, defines the capital structure block of its WACC (weighted average cost of capital) sheet with three formulas:

```
Market Cap = Price × Shares
Net Debt = Total Debt - Cash
Enterprise Value = Market Cap + Net Debt
```

Market capitalization is the stock price multiplied by the share count. Net debt is total debt with cash subtracted. Adding those two results gives enterprise value.